Whether Claude is on in Slack, which environment its sessions use, how it treats guests and which model it runs are all settled the same way in Claude Tag: the nearest settings level with a value wins. Those four are `enabled`, `environment_id`, `guest_policy` and `model`. Two further members, `instructions` and `reply_mode`, complete the set. Together the six make up the `settings` attribute on each workspace returned by `anthropic_beta_claude_tag_slack_workspaces` in the Anthropic Terraform provider.